To make and publish a social media video, a Claude agent might be given four general tools. Images come from text prompts through `generate_image`. Audio comes from text through `text_to_speech`. Stitching the images and sound into a video is done with FFMPEG, which Claude reaches through `bash`. Publishing the finished content to social media is the job of `post_media`. This tool set is the example that the Claude Academy course on Claude with Google Cloud's Vertex AI gives for a well-abstracted social media video creation agent.